# Troubleshooting: 400 errors after switching from Claude Sonnet 5.5 to Claude Sonnet 5.6

**Symptom:** A Claude API request that worked on Claude Sonnet 5.5 returns a 400 error once the model is `claude-sonnet-5-6`. The entries below cover five request settings that cause this.

**The message starts with `"thinking.type.between_tools" is not supported for this model.`**
The request sends `thinking: {"type": "between_tools"}`, the Claude Sonnet 5.5 setting for running with thinking off. Claude Sonnet 5.6 has no off setting. Move the code to adaptive thinking at `low` effort.

**The request uses structured outputs or strict tool use.**
Look through the schema for keywords that JSON Schema doesn't define, such as `nullable`. Claude Sonnet 5.6 refuses most of them. Remove or replace each one, even where Claude Sonnet 5.5 accepted it.

**The request includes the `computer_20251124` tool.**
Claude Sonnet 5.5 accepts this computer use tool on Amazon Bedrock, but Claude Sonnet 5.6 does not accept it. Move to the `computer_toolset_20260801` toolset, and update the agent loop along with it.

**The request uses the advisor tool (beta).**
Check which model is named as the advisor. Claude Sonnet 5.6 returns a 400 error when that model is Claude Sonnet 5.5. Choose a supported advisor; Claude Sonnet 5.6 itself is one.

**The request uses the MCP connector.**
Claude Sonnet 5.6 is stricter than Claude Sonnet 5.5 about the names given to MCP servers. The name `localhost:8080` fails because of its colon. A short name built from ASCII letters, digits, hyphens, and underscores can stay as it is. Any other name should be tested, and the server renamed if the API rejects it.

When one of these fixes changes the request's tools, apply it in new conversations rather than in ones already under way.